**Running a team agent that has tools and memory**

Whoever is responsible for building an agent for a team of people may want Claude to run that agent, equipped with tools and memory of its own. The Anthropic offering that does this is Claude Managed Agents. Builders who finish Claude Academy's course "Building effective human-agent teams" are directed to a short Academy tutorial about it, which takes four minutes.